**`inline` JWKS mode and the most common Kubernetes-side failure**

`inline` is the JWKS source mode in which a Kubernetes cluster's signing keys are pasted into a Workload Identity Federation (WIF) issuer for the Claude API. A JWKS key mismatch is the most common Kubernetes-side cause of a failed token exchange. For an `inline` issuer, the fix is to fetch the keys again and update the issuer:

```bash
kubectl get --raw /openid/v1/jwks
```

The issuer takes the contents of the returned `keys` array, without the surrounding `{"keys": [...]}` wrapper.